**Read, write, and validation limits in the Plugins API**

The read limit in the Claude Enterprise Plugins API is 300 requests per minute per organization and covers every `GET` endpoint plus marketplace validation. The write limit is 60 requests per minute. It covers creating a plugin or version, changing the served version, deleting, setting or removing an installation setting, and updating a marketplace. Marketplace validation carries a further limit of 10 requests per minute, shared by its two endpoints. A validation is checked against both of its limits before the request body is read.